Before a release, QA lead Beatriz needs to list where the questions from her team's remote Model Context Protocol (MCP) server should appear. The feature is MCP elicitation: form and link requests sent during a tool call. On specification version 2026-07-28, Claude's surfaces for them include:

- Chat conversations in claude.ai on the web and in the Claude desktop and mobile apps, when the call declares `elicitation`
- Interactive Claude Code terminal sessions and local sessions in the desktop app's Code tab, for servers added to Claude Code directly
- Local sessions in that Code tab for servers added as connectors, when the call declares `elicitation`
- The Claude Code extension for VS Code, version 2.1.346 or later

Older mobile app versions don't always show a request, so her testers should update the app first.